**When one timeout number is too coarse for a Python client**

Connecting, writing a request and reading a response may call for different limits. A float such as `timeout=20.0` cannot express that, but the Anthropic Python SDK lets the same option take an object with more granular settings:

```python
import httpx2
from anthropic import Anthropic

limits = httpx2.Timeout(60.0, read=5.0, write=10.0, connect=2.0)
client = Anthropic(timeout=limits)
```

Here `connect` is `2.0`, `read` is `5.0` and `write` is `10.0`. The object that carries them is an `httpx2.Timeout`.